Whether you must register your own GitHub App to connect Claude to GitHub's remote MCP server comes down to the URL entered for the custom connector. You need the App, supplied with its client ID and client secret together, for a read-only URL ending in `/readonly` or a toolset URL like `https://api.githubcopilot.com/mcp/x/issues`. To skip registration and have people sign in through the client Anthropic already registered with GitHub, enter the base URL, `https://api.githubcopilot.com/mcp/`.